Every morning at a university library, the loans dashboard crawls when dozens of staff open it at once. The systems librarian knows it runs on PostgreSQL but not where to start. The sql-queries skill in Anthropic's Data Analyst plugin gives five PostgreSQL performance tips that apply to her case. First, she can profile the slow queries with `EXPLAIN ANALYZE`. Next, she can create indexes on the columns that are frequently filtered or joined. Where a query uses a correlated subquery, meaning one that refers to the outer query, the skill prefers `EXISTS` over `IN`. For filter conditions that come up again and again, it suggests partial indexes, which cover only the rows matching a condition. For the morning rush of concurrent users, it recommends connection pooling.